# How to bring a topic to the MCP Security Interest Group's forum call

The Security Interest Group (Security IG) of the Model Context Protocol (MCP) community is the first stop for MCP-specific security topics. It vets incoming threats, security-relevant proposals and disclosure questions, then passes validated work to whoever owns it. Participation is open to anyone.

1. **Join the channel.** Find `#security-ig` on the MCP Contributors Discord. Discussion runs there asynchronously between calls.
2. **Watch for the call for agenda.** The group's facilitators post one in `#security-ig` before every monthly call.
3. **Add your topic.** Anyone may put an item forward in response to that post, so you do not have to be a facilitator to contribute.
4. **Attend the forum call.** It takes place once a month and runs for 45 minutes. The time goes to two jobs: triaging and routing the topics on the published agenda, and scoping Working Group proposals.
5. **Read the record.** Notes from the meeting appear in GitHub Discussions of the `modelcontextprotocol/modelcontextprotocol` repository, under the category "Meeting Notes - Security IG".

Before step 3, you may compare your idea with the discussion topics in the group's charter. That list shows the current agenda only. It is not exhaustive, and it will change as the group identifies new areas of interest, so a subject that is absent from it can still be proposed.

Check the scope as well. OAuth flows, scopes, client registration and token handling belong to the Authorization IG, while TLS, mTLS and certificate handling belong to the Transports Working Group.